**I'm repainting my living room and I'm hopeless at picturing colors from a list of codes. A friend mentioned Pagespool's Color Palette Generator for Claude. Does it just hand me swatches, or does it help me see how they'd look?**

It goes beyond a bare list. According to its Claude marketplace listing, the Color Palette Generator plugin has Claude say what each color in the palette is for. Claude also shows the colors, together with their hex codes, in a setting: on a house, in a room, on a website, on a brand sheet or on a wedding invitation. For a living room, the room view is the relevant one, and the hex codes give you an exact value for each color.